**Quality and usability in AI-generated classroom materials**

Two questions drive the rubrics that Anthropic and Learning Commons wrote for AI-generated K-12 materials. Does the output show strong pedagogy and appropriate rigor? Can a real teacher actually use it, given how it is formatted and scaffolded? The evals README of the k12-teacher-skills repository labels the first question quality and the second usability, and treats them as a pair of goals reflected in the four buckets of its P/R/O/M framework: Pedagogy, Rigor, Output/Formatting and Model Scaffolding.